A platform engineer supports a company that grew by acquisition, and its code is scattered: one group hosts on GitLab, another on Azure DevOps, and an older team still reviews in Gerrit. Before recommending a tool that pulls automated review comments into the coding agent, he has to check that it works for all three.

The Qodo plugin for Claude Code includes a skill named qodo-pr-resolver, which fetches Qodo's AI-generated review comments on the current branch's pull request and lets a developer fix them interactively or in batch mode. It supports five platforms: GitHub, GitLab, Bitbucket, Azure DevOps, and Gerrit. All three of his groups are on that list, so developers in each can run the same command, /qodo-pr-resolver, from their agent session.